Which credential leaves your shell on a Claude Platform Admin API call? For the `ant` CLI and the default client of Anthropic's SDK, the environment decides. An API key in the environment wins, even when an access token has been exported beside it. With the key variable unset, the exported token goes out on all calls from that shell, and the active `ant` profile doesn't change that. The key variable is `ANTHROPIC_API_KEY`, and the token variable is `ANTHROPIC_AUTH_TOKEN`.